**Is the "Turn on for all agents" button in self-hosted Claude Managed Agents just saving my selection? I'd like to click it now and trim the agent list afterward.**

That button does more than save. It launches the first risk detection check immediately, which sends the content of recent sessions to your inference provider, and you're billed for those calls.

Trim first. After you click **Turn on risk detection** on the console's **Risk detection** page, uncheck every agent that you want excluded, and only then click **Turn on for all agents**. The list can still be edited later through **More actions** (⋯) and **Select agents**, but by that point the first check has already started.